# Reviewing `claude-lock.json` when it shows up in a pull request

Repositories that manage Claude API resources with `ant apply` (`ant` CLI 1.30.0 or later) commit a lockfile, `claude-lock.json`, next to the resource files. A reviewer can read it in four passes.

**1. Origin.** Beside the top-level `"version": 1` is an `origin` object. Its `base_url` (such as `https://api.anthropic.com`), `organization_id` and `workspace_id` (a `wrkspc_...` value) say where the resources live.

**2. Coverage.** After `ant apply .` applies a whole directory, every file in the project has an entry. For a six-file project, look for `agents/reviewer.md`, `agents/lead.md`, `skills/pr-summary/SKILL.md`, `environments/cloud.yaml`, `memory_stores/review-notes.yaml` and `deployments/nightly.md`.

**3. Identity.** An agent's entry under `resources` has this shape:

```json
"./agents/summarizer.md": {
  "kind": "agent",
  "id": "agent_011CYm1BLqPXpQRk5khsSXrs",
  "version": "1",
  "hash": "d23251c8d99b3613a64f3f8d87f5fad4",
  "stamp": "1"
}
```

The `id` is the value to use when starting a session with that agent.

**4. Change tracking.** The remaining fields answer two separate questions.

| Question | Kinds | What is compared |
|---|---|---|
| Was the file edited? | All | `hash`, the fingerprint of the last content sent |
| Was the resource edited elsewhere? | Agents, skills | Recorded version against current version |
| Was the resource edited elsewhere? | Everything else | `updated_at` timestamp recorded in `stamp` |

To see what the branch would still change, check it out and run this from the repository root:

```bash
ant apply . --dry-run
```

The flag makes the command print its detailed plan and stop without modifying anything. New resources are listed with their fields, and updates are shown as field-by-field diffs, matching what `d` gives at the interactive approval prompt.